Mei, a freelance data analyst, signs up for an automation tool that asks her to paste in a long secret string so that her Claude usage is charged to her account. She wonders what she is actually handing over.

That string is an API key, and sharing one is the usual way to pay for Claude API usage on a third-party platform. Anthropic compares it to a password: anyone who has the key can make requests billed to the customer, so the platform has to keep it safe. Mei would be relying on the tool's builders to protect it.

Anthropic presents linked billing on the Claude Platform, launched in beta on November 17, 2026, as a more secure alternative. If her tool supports it, she links her Claude Platform organization and shares no key.